`bundle_on_call` and `bundle_attachment_not_supported` are two codes that the Claude Tag API can place in `error.details.error_code`. Either one tells you to change that bundle in claude.ai instead of through the API. A bundle holds what Claude needs, such as credentials and domain entries, and is attached to a Slack channel or workspace. The Claude Tag API that manages bundles from your own systems is in beta and is available to organizations on a Claude Enterprise plan.